**An inventory client that answers tool calls too late**

A warehouse app has a Claude Managed Agents client that collects requests for its custom stock-count tool and replies only after the agent goes quiet. The developer now wants the agent to keep talking with floor managers during slow counts, and asks whether the client can stay as it is.

Async tools, in beta on select models with the header `managed-agents-2026-04-01`, gives that behavior once `async_tools` is set to `{"type": "enabled"}` at session creation. It also places a requirement on the client. A call "waits on you" while it needs a confirmation or a result from your application, and the client must answer each such call when its event arrives.

An existing client might therefore need an update. Here the developer changes the handler so that it takes up each stock-count call on arrival of the event, without waiting for a quiet moment.